Request spans in Claude Code's detailed beta tracing can be missing the `response.model_output` attribute after the update to version 2.1.354. That release made a value of `0` for one variable drop the attribute as well. Keeping the attribute takes either no value at all for that variable or a value of `1`. The variable is `OTEL_LOG_ASSISTANT_RESPONSES`, shown here with the value that keeps it:

```
OTEL_LOG_ASSISTANT_RESPONSES=1
```